**Our dashboard has room for two Claude speed metrics. What do people usually measure, and how do the numbers differ?**

Two terms you'll commonly meet are baseline latency and time to first token (TTFT).

Baseline latency is the time the model needs to process the prompt and generate its response, with input and output tokens per second left out of consideration. Treat it as a general indication of how fast a model is.

TTFT starts its clock when the prompt is sent and stops when the model generates the first token of the response. It is particularly relevant when you use streaming, where the Claude API sends output before the whole response is finished, and you want users to have a responsive experience. For a streamed, user-facing feature, TTFT is the figure to watch closely.